**The `/v1/skills` listing endpoint**

`/v1/skills`, called with `GET`, returns the list of Agent Skills that are available on the Claude API. Agent Skills are packages of task-specific instructions and files, such as Anthropic's pre-built `docx` and `pdf` skills, which Claude loads when relevant. The call takes no beta header.

```
GET /v1/skills
```